Lucía onboards customers for a legal-research startup that uses Claude Platform on AWS. A new customer has sent an AWS KMS key ARN, and she wants one command that registers it.

The beta Create External Key endpoint does this by creating an external key config, an organization-owned record of the key that workspaces attach to for encryption:

```bash
curl https://aws-external-anthropic.$AWS_REGION.api.aws/v1/organizations/external_keys \
    -H 'Content-Type: application/json' \
    -H 'anthropic-version: 2026-10-21' \
    --aws-sigv4 "aws:amz:$AWS_REGION:aws-external-anthropic" \
    --user "$AWS_ACCESS_KEY_ID:$AWS_SECRET_ACCESS_KEY" \
    -H "x-amz-security-token: $AWS_SESSION_TOKEN" \
    -H "anthropic-workspace-id: $ANTHROPIC_AWS_WORKSPACE_ID" \
    -d '{
          "provider_config": {
            "kms_arn": "arn:aws:kms:us-east-1:111122223333:key/abcd1234-5678-90ab-cdef-000011112222",
            "type": "aws"
          },
          "user_profile_id": "uprof_01SDCCSbTxrXDpWc1phhtcfK"
        }'
```

She substitutes the customer's ARN and user profile ID; a user profile represents one customer. AWS SigV4 signing authenticates the call, with no Anthropic API key. The binding to the profile is permanent, and the key can only be attached to a Workspace with that same profile.